To review the portfolio of a client or household in Claude Cowork, an advisor can have holdings and tax lots pulled from the custodian and performance pulled from whichever portfolio platform is connected: Orion Connect, Addepar or Envestnet/Tamarac. The plugin Claude for Financial Advisors does this with its portfolio-rebalance-review skill. Use of the plugin is limited to financial professionals, and it is not investment advice.